Every Monday, a corporate development manager named Tomás logs into several financial data sites, exports what he needs and pastes the numbers into a chat with Claude. Gathering takes most of the morning, and the figures start aging once they're exported.

Connectors replace that routine. A connector gives Claude access to a financial data provider, so Claude conducts its research and analysis on current data instead of relying on material gathered by hand from multiple sources.

To set this up, Tomás opens his settings in Claude and browses the connector library, which lists tools from trusted financial partners. After enabling a connection, he names the provider in his request, for example by asking Claude to get a company's financials from Daloopa or to pull comparable public companies from S&P Global.